**Q: We built an internal Claude Code plugin with hooks and published it in our own marketplace. I'm searching our OpenTelemetry backend for `claude_code.hook_plugin_metrics` and finding nothing for it. Is our exporter misconfigured?**

An empty result here doesn't point to your exporter. The `claude_code.hook_plugin_metrics` event shows what a plugin's hooks report, but Claude Code emits it only for hooks in official-marketplace plugins. A plugin from your organization's own marketplace doesn't qualify, so its hooks produce no such event. If people in your organization run official-marketplace plugins that have hooks, those are the plugins this event covers.